**Finding out which skills an MCP server has**

When a client needs to know what skills a Model Context Protocol (MCP) server offers through the `io.modelcontextprotocol/skills` extension, it sends a JSON-RPC request and reads the `skills` array in the result. Required request metadata MUST accompany every real request, even though `_meta` is left out of the short form shown here for protocol revision `2026-07-28` or later:

```json
{"jsonrpc": "2.0", "id": 1, "method": "skills/list", "params": {}}
```

The discovery method named in that message is `skills/list`.